A production supervisor at a stamping shop had just started using the claude-for-manufacturing plugin and wondered whether her morning report would break because nobody had ever shared a drawing of the shop floor. It does not. The plugin's floor layout contract covers the case where the plant profile has no `### Floor layout - <site>` section at all. The `daily-production-report` skill, at step 9a, skips the floor view, which is the schematic that places each machine's figures where the machine sits, and prints one line:

"No floor layout is on file. Attach a floor plan (PDF or image) to set one up."

Nothing else in the report changes. To get the view, she attaches a PDF or image of the plan in an attended setup turn, confirms the matches between drawing labels and machines in the data, and types her name or role. Later runs then read the saved layout.